**Is the workspace header mandatory when downloading files?**

*A colleague told me that every Claude API file download needs `anthropic-workspace-id` or it gets rejected. I'm writing a small wrapper and want to know which headers to expose.*

Your colleague is overstating it. The Download File endpoint (`GET /v1/files/{file_id}/content`) defines two headers, `anthropic-version` and `anthropic-workspace-id`, and both are optional strings. Your wrapper can expose each as an optional argument.

In practice, the example curl requests for every platform send `anthropic-version: 2026-10-21`. Only the Claude Platform on AWS example adds `anthropic-workspace-id`, set to `$ANTHROPIC_AWS_WORKSPACE_ID`. The example against `api.anthropic.com` leaves the workspace header out. Authentication is handled separately from these two headers; on `api.anthropic.com` it is `Authorization: Bearer $ANTHROPIC_API_KEY`.